Priya coordinates volunteers for a food bank and wants help from Claude with a shift schedule that two colleagues will also review. She opens Slack to start a conversation with both of them and wonders what steps bring Claude in.

Claude Tag, which lets people work with Claude in Slack, takes two steps in a group DM (a direct message among several people). First, Priya adds Claude as one of the people when she creates the group DM, alongside her two colleagues. Second, she mentions @Claude in a message with her request, such as "@Claude draft a shift schedule for Saturday."

Anthropic's Claude changelog described these steps on October 2, 2026, when it announced group DM support. At that date Claude Tag was in beta on Team and Enterprise plans, and the feature let a few people share a task without creating a channel.